**Q: Am I right that Medgate chose to expand Claude Code to all its engineers once the pilot ended?**

Yes. Following the success of its three-month pilot with four teams and approximately 15 engineers, the telemedicine provider Medgate decided to roll out Claude Code across its entire engineering organization. The decision also covers the methodology of OWT, the Swisscom company and consulting firm that partnered on the pilot. Anthropic's case study quotes Medgate's CTO, Paul de La Rochefoucauld: "We're developing at startup speed with enterprise reliability." He added, "Our ability to respond to changing healthcare needs has been completely transformed." The case study describes the rollout as a decision Medgate has made.